**Q: I use `/loop` a lot in Claude Code. Can a Stop hook see what's scheduled to wake the session later?**

Yes, through the `session_crons` array in the `Stop` input. Each entry is one session-scoped scheduled wakeup, and the entries come from `CronCreate`, `ScheduleWakeup`, and `/loop`.

```json
{
  "id": "cron-001",
  "schedule": "0 9 * * 1-5",
  "recurring": true,
  "prompt": "check the build"
}
```

Here `id` identifies the cron task and `schedule` is its cron expression. A `recurring` value of `true` marks a task that fires again on every match, while `false` marks a one-shot wakeup whose schedule encodes a single fire time. The `prompt` is what gets submitted when the cron fires. It is limited to 1000 characters and shows a `… [+N chars]` marker when clipped.